If a Claude apps gateway at v2.1.232 or later exits during startup with an error pointing at a policy field, look for a blank value in the user-matching config. Three blanks halt it: a `groups` list with nothing in it, a blank item inside `groups` or `admin_groups`, and an `email_domain` with no content. These stops come from the validation the gateway runs at boot over each policy's `match` block and over `admin_groups` in `gateway.yaml`. This policy would fail that way:

```yaml
managed:
  policies:
    - match: { groups: [] }
```